Chloe is preparing a conference talk on coding agents and wants a vendor's own explanation of why it brought an outside agent into its editor. Anthropic's case study on JetBrains quotes Denis Shiryaev, Group Product Manager at JetBrains. "Claude Code has earned broad recognition among professional developers," he said. Shiryaev added that JetBrains was excited to build off Anthropic's Agent SDK to power Claude Agent and make it natively available. In his account, developers can now use Claude's agentic capabilities, "the same ones that make Claude Code so effective," to accomplish high-value tasks directly inside JetBrains. Claude Code is Anthropic's standalone coding agent, and Claude Agent is the JetBrains agent built on the same SDK. Chloe can attribute both points to Shiryaev on her slide.